Claude Managed Agents, in public beta as of December 7, 2026, is the Anthropic-hosted option for an agent's runtime and infrastructure in Anthropic's forward deployed engineering (FDE) playbook. The alternatives are a third-party provider or a company's own infrastructure, as with Self-hosted Claude Managed Agents, which keeps the managed harness while the agent runs on premises. In the FDE team's experience, existing constraints usually drive the choice more than the agent does: where data can go, what the platform team already operates, and who maintains the agent after handover. Teams also weigh how much infrastructure they want, and are able, to manage.